**`retries_exhausted` on an idle event. What now?**

Treat it as a terminal failure. When a Claude Managed Agents `session.status_idle` event has `stop_reason.type` of `retries_exhausted`, do two things in order: break out of the event stream loop, then call `sessions.retrieve()` to check the session's error state. In TypeScript, inside your `for await` loop and just after it:

```ts
for await (const event of stream) {
  if (event.type === 'session.status_terminated') break
  if (event.type === 'session.status_idle' && event.stop_reason.type !== 'requires_action') break
}
const s = await client.beta.sessions.retrieve(session.id)
```

This exit condition also fires on `end_turn`, which is normal completion, so record which stop reason ended the loop. Otherwise a failed session gets reported as a success.